A head of IP suspects that the way she describes her team's process has drifted from what its written templates say. The cold-start-interview skill in the ip-legal plugin, part of Anthropic's anthropics/claude-for-legal repository, includes a step for this. After she shares her practice documents during `/ip-legal:cold-start-interview`, the skill tells Claude to read them and extract the actual positions: enforcement thresholds, the approval chain, brand watch settings, and open source (OSS) rules. Claude is also told to "Note deltas between stated positions and what templates/playbooks actually require." A delta here is a difference. If she names one approver for sending a cease-and-desist letter while her enforcement playbook names another, that mismatch is the kind of gap the skill tells Claude to note.